A secure sandbox for Claude's code takes one small addition to a Claude API request. There are no inputs to describe, because this server-side tool requires no schema, and Claude takes care of everything after the declaration. The object to place in the request's `tools` array is the code execution tool, whose type is `code_execution_20260120`:

```json
{
  "type": "code_execution_20260120",
  "name": "code_execution"
}
```